`meeting_service_interface.h`, `meeting_recording_interface.h` and `meeting_participants_ctrl_interface.h` are the three C++ headers required for local recording with the Zoom Meeting SDK on Windows, according to the partner-built Zoom plugin in anthropics/knowledge-work-plugins. The first is included directly, while the other two sit under the `meeting_service_components` directory.

```cpp
#include <meeting_service_interface.h>
#include <meeting_service_components/meeting_recording_interface.h>
#include <meeting_service_components/meeting_participants_ctrl_interface.h>
```